An existing `mcp__memory` entry in `disabledBuiltinTools` has a second effect in version 19.9903.0 and later of Claude Desktop on third-party (3P), the setup where an organization sends Claude Desktop's inference through a provider it configures. Some admins may have added the entry to block an MCP server named memory. Anthropic noted on Dec 10, 2026 that the same entry now turns off Claude's memory outside Code too.